Which settings govern Claude in a Slack channel that the Claude Tag API doesn't list? The workspace's settings do. Absence from the channel lists means nothing is stored at the channel level, which leaves the workspace as the level to follow. Claude Tag describes these as channels that aren't set up, and an auditor should infer their configuration from the workspace. The API is in beta, with access restricted to Claude Enterprise organizations.